# A conversation about an unexpected `is_virtual`

Two developers at a Claude Enterprise organization were testing the beta Claude Tag API. With the Compliance API on, one of them changed `model` and `reply_mode` on a Slack channel and opened the `ccr_agent_updated` event in the Activity Feed.

**Ines:** I changed two settings, but `updated_fields` has four names: `default_model`, `self_sleep`, `wake_level` and `is_virtual`.

**Tomas:** The first three cover your edits. The feed calls `model` `default_model`, and any change to `reply_mode` lists both `self_sleep` and `wake_level`. In the same way, `enabled` shows as `slackbot_version`, `instructions` as `system_prompt_addendum`, and `environment_id` as `default_environment_id`. Only `guest_policy` keeps its name.

**Ines:** Then which setting is `is_virtual`?

**Tomas:** None. It tells you that nobody had stored a setting or attached a Bundle there until your API request.

**Ines:** Claude has been in that channel for a while, though.

**Tomas:** Setup is a different matter. The name appears for a channel that had no settings when it was set up, whether through Claude's first use, a person adding Claude, or the API. It also appears for a workspace where Claude was never used, unless connecting its Enterprise Grid set that workspace up.

**Ines:** But I read the channel first and got a reply mode back.

**Tomas:** Did someone pick it in Slack? For `is_virtual`, a reply mode chosen by a person in Slack isn't a stored setting, even when a read returns it. The starting model of a code channel, meaning a channel started from another channel, doesn't count either.

**Ines:** Then my report will skip `is_virtual` when it counts changed settings.